**Q: Is there anything in Anthropic's plugin repos about putting a real Zoom call inside my own app?**

Yes. Anthropic's knowledge-work-plugins repository on GitHub has a partner-built folder that contains a Zoom plugin, a Claude plugin for planning, building and debugging Zoom integrations. One of its use-case guides is called "Embed Meetings." It covers using the Zoom Meeting SDK to embed complete Zoom meetings, with Zoom's UI and features, into a web or mobile application.

The guide lists one skill as needed, zoom-meeting-sdk, and marks it as the primary skill. The file sits at `partner-built/zoom-plugin/skills/general/use-cases/embed-meetings.md` and includes web setup code, UI customization, event handling and ways to leave or end a meeting.